**Paging through Claude for Government audit events without building your own cursors**

To move between pages of results from the Claude for Government Compliance API, copy the cursor values out of the previous response unchanged. Do not assemble or edit them, since they are opaque values meant only to be handed back. Continuing onward uses `after_id=<last_id>`, while going in the other direction uses `before_id=<first_id>`, and a single request accepts only one of the two. The cursors to copy are the response envelope's `last_id` and `first_id` fields.